**Odd one. Mid-conversation I added a custom tool named `wait` through `tool_addition`. Now referencing `wait` again doesn't clear my async tool error. What's going on?**

Your custom tool replaced the async wait tool. In the Claude Messages API, a later reference to `wait` doesn't bring the wait tool back until you resolve that replacement, so you get the 400 error `must leave the wait tool available after its last message`.

Give the custom tool another name in every block that defines it, and rename its earlier calls in `messages`. If Claude never called that tool, you can remove the block instead.

Check for a second cause too. If a `tool_removal` block also withdrew the wait tool, add it back with a `tool_addition` block that references `wait`.